A gardening app answers plant-care questions using Claude through Google Cloud. The developer sets the model ID to `claude-opus-5-6`, sends a test question about yellowing tomato leaves, and receives a 403 error. She rechecks the request body and finds nothing wrong.

On Claude Models on Google Cloud (Google managed), requests to Claude Opus 5.6 return a 403 error until data sharing is turned on. Turning on data sharing is the fix. Projects approved to use the model with zero data retention (ZDR) are exempt from this step.

The error is tied to the model's retention rule: Claude Opus 5.6 requires 30-day data retention unless the organization is eligible to use it with ZDR, and that requirement applies on cloud platforms too. The status code differs by platform. On the Claude API, a request that doesn't meet the requirement returns a 400 error rather than a 403.